A district education officer in West Africa wants extra help for pupils who struggle with math and for the teachers who prepare their lessons, but she doesn't want anything that pushes aside the schools and curriculum already in place. Rising Academies, an education organization working with communities across Sub-Saharan Africa, built two tools for this kind of need, both using Claude on the Claude Platform. Rori is a virtual math tutor for students. Tari, newly launched when Anthropic published its case study on Rising Academies, is a support system for teachers. Both are mobile-based. They are designed to complement existing educational systems: they add learning resources through widely used mobile platforms, so pupils and teachers get them alongside their regular schooling.